`group.api_key_id` appears populated on rows from the Claude API's beta endpoint `GET /v1/organizations/analytics/usage` when the request includes `group_by[]=api_key_id`. It holds the tagged ID (`apikey_...`) of the API key that authenticated the requests. The value is independent of attribution: it names the key whichever identity the `actor` dimension resolves to, such as a user or a service account. Usage that no API key authenticated has a null `api_key_id`.